Python developers do not have to assemble a query string by hand to see assistant text arrive incrementally from a Claude Managed Agents session. They pass the event types to preview as an ordinary list when opening the session stream, and a one-item list holding `"agent.message"` requests text previews for that connection:

```python
stream = client.beta.sessions.events.stream(session_id=session.id, event_deltas=["agent.message"])
```

The keyword argument is `event_deltas`, which corresponds to the HTTP query parameter `event_deltas[]` on the stream endpoint.